**How an LLM judge grades RAG answers end to end**

Retrieval augmented generation (RAG) lets Claude answer questions from a knowledge base that it retrieves from. The Claude Cookbook guide "Retrieval augmented generation," published July 2, 2024, measures the full pipeline with an end-to-end evaluation. A judge model compares each Generated Answer, produced by the RAG system, with a reference Correct Answer. In the recorded run, Claude 3 Haiku generated the answers and Claude 3.5 Sonnet acted as judge.

Every verdict has the same shape. The judge replies inside `<content>` tags, writes its reasoning in an `<explanation>`, and then gives the result:

```
<content>
<explanation>...</explanation>
<is_correct>true</is_correct>
</content>
```

A failing answer receives `<is_correct>false</is_correct>` instead.

Claude 3.5 Sonnet's verdicts in that run followed three patterns.

First, substance counted and wording did not. An answer passed when it conveyed the same key information as the Correct Answer, even if it was phrased differently or added detail that did not contradict the reference.

Second, leaving out a critical piece failed the answer. One question had a Correct Answer that described two ways to specify API parameters. The Generated Answer gave only one of them, and the judge marked it false.

Third, wrong code could fail an otherwise sound answer. An answer about specifying the API key explained the general concept properly and included an accurate Python example, but its TypeScript example used OpenAI's SDK syntax instead of Anthropic's. The judge marked the whole answer incorrect.

These patterns describe Claude 3.5 Sonnet in the recorded run, and the guide warns that absolute scores will differ when the evaluation is re-run on current models.